Stray line breaks and odd invisible characters show up in the quotes on a course designer's reading portal. The quotes come from `cited_text`, the supporting passage that the Claude API's citations feature (supported on all current Claude models) returns for a PDF. This field can contain extraction artifacts: `\r\n` line breaks, and `\u0002` characters where words were hyphenated, as in "self\u0002improvement". It may need cleaning before display. The Claude Cookbook's Python helper replaces line breaks and collapses repeated spaces in the first two lines below, and the third line is an added step that drops the control character:

```python
cited_text = citation.cited_text.replace("\n", " ").replace("\r", " ")
cited_text = " ".join(cited_text.split())
cited_text = cited_text.replace("\u0002", "")
```

Here `citation` is one item from a text block's `citations`. Deleting the character repairs "prefer\u0002ences" as "preferences" but turns "self\u0002improvement" into "selfimprovement", so she should review the results.